**Code review: session handling for signing in with Claude**

This change adds refresh and disconnect logic to an app that uses signing in with Claude, a Beta Service. The app is a public client, meaning that it sends no client assertion, and it requests `openid` and `offline_access`. Four items need revision.

**One validator handles every ID token.** The patch compares `nonce` on tokens from both sign-in and refresh. A refresh that includes `openid` does return an ID token with an unchanged `sub`, but that token has no `nonce`, so the check must be removed from the refresh path. The same path also reads `auth_time`, `amr` and `email_verified`, and none of those is present after a refresh.

**`invalid_grant` triggers a retry loop.** On a refresh, this error says the refresh token is expired or no longer valid. Replace the loop with a new sign-in.

**The revocation request includes `connection_id`.** A sign-in's token response contains no such field, and a sign-in has no user profile. A public client that sends `connection_id` or `user_profile_id` receives `unauthorized_client` from the revocation endpoint. Limit the request to `client_id` and `token`.

**Disconnect sends the first token ever stored.** Signing in with `offline_access` establishes a sign-in connection between the person and the app. Ending it, along with every access and refresh token under it, takes the newest refresh token or the access token issued alongside. Tokens that predate the person's latest sign-in with `offline_access` won't end the connection, so read the most recently saved token.